Splitting connector usage per member, per RBAC (role-based access control) group, or per product surface adds the chosen dimension's value to each row as an extra field, and paging with `next_page` works as usual. The three choices are `user_id`, `rbac_group_id` and `product`; anything else is rejected with 400, and the list is capped at 100 entries. Claude Enterprise organizations with a `read:analytics` key request this breakdown through `group_by[]` on the Claude API's beta Get Connector Usage endpoint:

```
GET /v1/organizations/analytics/connectors?date=2026-03-02&group_by[]=product
```